# Decision guide: where an item goes in an `oncall-handoff` report

The report template of the `oncall-handoff` skill, part of Anthropic's claude-tag-oncall plugin, sorts what happened during an oncall window by questions like these.

**Was there a high-urgency page or a formal declaration?** Those two things alone qualify an event for Incidents. It then gets a four-line block, with blocks ordered newest first. If four lines are too few, the template calls for a postmortem and keeps the block at four.

**Does someone still have to act?** List it under Open items, one line each and the most urgent at the top. The line gives the item, an imperative next step, who (a plain-text name or team), and the link to the Slack thread where it was handled, plus the incident channel when there is one. Items brought forward are tagged *(carried, still open)* or *(carried, dormant — unchanged since `<date>`)*, unless no previous report exists, in which case the tags are left off.

**Is a workaround holding the system together?** That counts as an open item. Its entry states what removes the workaround and when.

**Did a monitor keep firing with nothing actionable?** It does not get its own section. Put a proposal in the verdict column of the alerts table: tune to a stated value, re-route, convert to a ticket, or delete. Label it coverage when a human noticed what no rule watched, late when the rule fired long after onset, or noise when it fired repeatedly and was ignored. These labels match the postmortem skill's taxonomy for detection gaps.

**Is it context for the next shift?** Notes for next oncall takes dated, concrete, short entries: planned maintenance, a flaky dependency to distrust, a customer mid-migration, or a wrong runbook step with its correction. Requests that the outgoing oncall fielded get one line if there were enough to form a pattern.